Play Sheet Music is a plugin listed in the Claude marketplace on claude.com. Its listing describes it in a single sentence: "Ask Claude to generate and play some sheet music for you with a visual component." The plugin therefore covers two actions, generating the sheet music and playing it, and pairs them with something visual. The listing page carries an "Add to Claude" link, which opens in a new tab.